**Decision Guide: Which Kind of Question to Ask the Super.com Integration for Claude**

The Super.com integration for Claude handles hotel price searches at two scales, and it provides four tools, which are the named functions an integration makes available to Claude. The tool names divide evenly between the two scales, two ending in `_for_hotel` and two ending in `_for_city`.

**When the hotel is already chosen.** A traveler who knows where they want to stay can ask for the cheapest room at that specific hotel. The hotel-level tools are `get_rates_for_hotel` and `get_lowest_price_for_hotel`.

**When only the city is chosen.** A traveler who is open to different properties can ask to compare prices across an entire city to find the best value. The city-level tools are `get_rates_for_city` and `get_experiences_for_city`.

**What informs the choice afterward.** The integration's listing says that results include hotel ratings, amenities and photos, so a user can judge the options on more than price. Each result set also comes with a direct booking link.

**Where the booking happens.** After comparing options, the user books on Super.com. The listing places the search and the comparison inside Claude and the reservation itself on the Super.com site, which the booking link leads to.